**Q: I assumed that turning on the Compliance API unlocks every endpoint in it. Is effective organization settings included automatically?**

Not automatically. The effective organization settings endpoint, `GET /v1/compliance/organizations/{org_uuid}/settings`, is enabled separately from the rest of the Compliance API, and that enablement is per parent organization. Having the Compliance API on does not mean that your parent organization has access to this endpoint.

The symptom of missing access is a 404 Not Found on every request, including requests that use valid UUIDs of linked organizations. When you see that pattern, contact your Anthropic representative. A missing `read:compliance_org_data` scope looks different, since it returns 403 Forbidden rather than 404.